`allowCrossMarketplaceDependenciesOn` is an allowlist in a Claude Code marketplace's `.claude-plugin/marketplace.json`. It holds the names of other marketplaces from which plugin dependencies may be installed. The list belongs in the root marketplace, which is the one hosting the plugin that the user is installing, and it names the target marketplace that holds the dependency.

```json
{
  "name": "your-marketplace",
  "owner": { "name": "Your Org" },
  "allowCrossMarketplaceDependenciesOn": ["your-shared-marketplace"],
  "plugins": [
    {
      "name": "deploy-kit",
      "source": "./deploy-kit",
      "dependencies": [
        { "name": "audit-logger", "marketplace": "your-shared-marketplace" }
      ]
    }
  ]
}
```